`text_delta` is the delta type for `text` content blocks in a streamed Claude Messages API response. It appears in the `delta` field of a `content_block_delta` event, and its `text` field holds the new piece of output:

```sse
event: content_block_delta
data: {"type": "content_block_delta","index": 0,"delta": {"type": "text_delta", "text": "ello frien"}}
```

Every `content_block_delta` has a typed `delta` and an `index`, which identifies the `content` block being updated. Here the update applies to the block at index 0.